**The suggested advice-handling block for the advisor tool**

Anthropic's advice-handling prompt for Claude's beta advisor tool (`advisor_20260301`) tells the executor model to give serious weight to guidance from the stronger advisor model. The executor adapts when a step fails empirically or when primary-source evidence contradicts a specific claim. A passing self-test does not count as evidence that the advice is wrong. If data already retrieved points one way and the advisor points another, the executor surfaces the conflict in one more advisor call instead of silently switching, because a reconcile call is cheaper than committing to the wrong branch.